An engineer on a sheet-music arranging service has audited every line that touches stored conversations and found no edits. Still, threads begun under a former contractor's account continue on Claude Opus 5 without their earlier reasoning.

One preserved-thinking rule concerns where a `thinking` block came from. The Claude API can leave out a block that another account produced if that account is no longer in good standing. The rule applies to requests to Claude Fable and Claude Mythos models, Claude Opus 5, Claude Opus 5.5, Claude Opus 5.6, Claude Sonnet 5.5, Claude Sonnet 5.6 and Claude Haiku 5.5.

Such a request succeeds, and the model replies without the omitted block's reasoning. Because the trigger is the producing account's standing, fixes aimed at history edits, such as keeping messages append-only, will not bring the block back, and the engineer can stop hunting for a rewrite.